**Checking webhook health on refresh in the MCP Events extension**

A client that wants to know whether its webhook endpoint is receiving events can look at the response it gets when refreshing the subscription, instead of running extra monitoring. In the MCP Events extension (SEP-3415, Final, created 2026-10-05), refreshing through `events/subscribe` may return fields such as `active`, `lastDeliveryAt`, `lastError` and `failedSince`. Servers are free to omit this information, so a client cannot count on it being present. The fields are grouped in the `deliveryStatus` object, shown here for a healthy subscription:

```json
"deliveryStatus": {
  "active": true,
  "lastDeliveryAt": "2026-02-19T16:28:00Z",
  "lastError": null
}
```